**Which key can read a Plugin's installation settings**

Three scopes grant read access to a Plugin's installation settings in a Claude Enterprise organization. Two belong to Admin API keys: `read:plugins` and `read:org_audit`, either of which is enough. The third, `read:compliance_org_data`, belongs to a Compliance Access Key and counts only during the time the Compliance API is enabled. These are the credentials that the Claude API takes for List Plugin Installation Settings, the Plugins API call at `GET /v1/organizations/plugins/{plugin_id}/installation_settings`.